Before the reconnect loop looks at an ID, it looks at a type. Python code that rejoins a Claude Managed Agents session (beta) on a connection without delta previews enabled (previews of text still being generated) moves past two types with `continue`, and reads `event.id` only on the events that remain. The types filtered out at that first step are `event_start` and `event_delta`.

```python
with client.beta.sessions.events.stream(session.id) as stream:
    history = client.beta.sessions.events.list(session.id)
    seen_event_ids = {past_event.id for past_event in history}
    for event in stream:
        if event.type == "event_start" or event.type == "event_delta":
            continue
        if event.id in seen_event_ids:
            continue
        seen_event_ids.add(event.id)
```